A repository's monthly spend limit keeps Claude Code's PR Steward, the feature that pushes fixes to GitHub pull requests, from starting on more pull requests in that repository once the limit is reached. After the limit is raised or the month's spend resets, a paused PR Steward picks up again at the next push or comment. Promotional credits are an exception: work that they cover continues past the limit. The limit is changed in the repository's **Edit** dialog on the **Claude Ship** page.